**New to Managed Agents: can code inside the sandbox call the Claude API like any other client?**

I'm planning an agent whose scripts run in a `limited` cloud sandbox and make their own Claude API requests. I assumed an API call is an API call, wherever it starts. Is that right?

**Answer:** It isn't. Claude Managed Agents is in beta (beta header `managed-agents-2026-04-01`), and the Claude API restricts what code in a `limited` cloud sandbox may call. Certain calls fail with a 400, 403 or 404 error even when the key is valid. Examples include redeeming a fallback credit on the Messages API (400), creating a vault (403), changing a memory store (403), and uploading or downloading files with a key that another organization owns (404). Plan to make such calls from outside the sandbox.